Anthropic does not endorse, maintain, or audit extension marketplaces, because they are third-party software. That holds even for the marketplaces where its own Claude Code extension for VS Code is offered. Anthropic submits that extension for publication in two such places, namely the Visual Studio Marketplace and the Open VSX Registry.